**The help link shown during auto-connect setup**

An administrator configuring auto-connect in Claude can see a link to the connector vendor's own instructions. The link appears because the developer put its URL on the connector's directory listing. Those instructions should take the administrator through the admin settings in the vendor's product, entering a Claude issuer URL included. This published guide is the setup documentation expected of connectors that support Enterprise Managed Auth, the name behind auto-connect on Claude's Team and Enterprise plans.